**Q: My MCP server names every pending question `"q"` in `inputRequests`. There's only ever one at a time, so reusing the key after it's answered seems harmless. Is it?**

That breaks a MUST. Under SEP-2663, the MCP Tasks Extension proposal created 2026-04-27, each key in a task's `inputRequests` MUST be unique over the lifetime of that task. A server MUST NOT reuse a key after a response for it has been delivered, and it MUST NOT use one key for two distinct requests.

The rule guarantees that `inputResponses` under a given key always refer to the request that the client expects. It also makes deduplication across polls unambiguous, and it lets servers ignore responses for unknown or already-satisfied requests. A client that deduplicates by key could skip your second `"q"` as a repeat. SEP-2663 is a historical record, and the current MCP specification is authoritative.